`error.type` is the attribute that explains a failed call on an OpenTelemetry span from the `anthropic` SDK. A span's status is OK when the Claude API call returned and ERROR when it raised. For an ERROR span, `error.type` holds one of three kinds of value: an API error type such as `rate_limit_error` or `overloaded_error`, an HTTP status such as `502`, or `connection_error` / `client_timeout_error` for a transport failure. SDK tracing is in beta, so attributes can change between versions.